**Worked example: checking March 2026 spend against the invoice**

An analyst at a Claude Console organization wants March 2026 spend per model from `GET /v1/organizations/analytics/cost`, an endpoint of Claude Platform's Usage and Cost Analytics API (beta). The figures here are illustrative.

She sets `starting_at` to March 1 and `ending_at` to April 1, both at 00:00 UTC, and groups by `model`. Midnight matters because the API rounds each end down, to the hour when there is no bucket width and to a UTC bucket boundary when there is one. With midnight ends, this read and a later `time_bucket_width=1d` read span exactly the same period. An earlier response showed a `data_refreshed_at` in April. That field marks where complete data ends, and her `ending_at` sits before it.

Her first try filters on a mistyped `models[]` value and returns no rows. The API raises no error for a misspelled model or an unknown ID, so she checks the other explanation for emptiness: `data_refreshed_at: null`, which would mean no data had landed for the range. The range is already known to be complete, so she corrects the spelling.

One row now shows `list_amount` as `"48000"` and `amount` as `"43200"`. Both are decimal strings in cents. The list price was $480.00, and the cost after discounts was $432.00. Credits have not been subtracted from `amount`.

Two more points separate her total from the bill. Requests under a Priority Tier commitment add zero token cost on `/cost`, and the commitment fee is not part of the data. A closed month such as March can also still be revised. She uses the API result for the per-model breakdown and takes the billed amount from the invoice.